# How to Find Built-in Tool Results in a Bedrock Session Thread

These steps use the beta Managed Agents API for Amazon Bedrock to go from a session to the results of built-in tool calls in one of its threads. In every path, `{session_id}` stands for the session's identifier and `{thread_id}` for the thread's identifier.

**Step 1: List the session's threads.** Call List Session Threads, whose path names the session and no thread.

```http
GET /anthropic/v1/sessions/{session_id}/threads
```

**Step 2: Retrieve the thread of interest.** Get Session Thread fetches one thread. Its path adds the thread identifier to the path from the first step.

```http
GET /anthropic/v1/sessions/{session_id}/threads/{thread_id}
```

**Step 3: List that thread's events.** Appending `/events` gives the List Session Thread Events endpoint, which lists the events of the thread.

```http
GET /anthropic/v1/sessions/{session_id}/threads/{thread_id}/events
```

**Step 4: Check for two event types.** The result of a built-in tool call does not always arrive under one name. It can be a `user.tool_result` event, and it can be an `agent.tool_result` event. Write the handling code so that it accepts both. A filter that matches `agent.tool_result` alone would skip any result that appears as `user.tool_result`, and a filter that matches only `user.tool_result` would skip the other kind.

All three requests in this procedure use the GET method, and each path extends the one before it by a single segment.